`ssh.bitbucket.org` began counting as Bitbucket Cloud in Claude Code 2.1.335 (December 3, 2026). Sessions name bitbucket.org as their source, `--teleport` matches them, and OpenTelemetry repository attributes report bitbucket.org. On the self-hosted runner, this option was extended to cover bitbucket.org sources, so its key needs access to those repositories:

```
--git-ssh-rewrite ssh.bitbucket.org
```

Order of updates matters. A runner whose `--git-ssh-rewrite` lists only `ssh.bitbucket.org` or `altssh.bitbucket.org` has to be updated before users' CLIs are, or it clones over https.